An absolute neutrophil count (ANC) of ≥1.5 × 10^9/L is the restart threshold for all three neutropenia rows. After Grade 4 (<0.5 × 10^9/L) the dose drops one level; after Grade 3 (0.5-<1.0 × 10^9/L) it drops only when recovery exceeds 7 days. Febrile neutropenia adds hospitalization, broad-spectrum antibiotics and 48 afebrile hours before restart, followed by a one-level reduction, consideration of G-CSF prophylaxis, and discontinuation if it occurs a second time despite G-CSF. The rows belong to the template hematologic toxicity table of the clinical-trial-protocol skill in anthropics/healthcare, whose generated protocols are not medical advice.